# `cacheTtl` in a Claude Code subagent's `experimental` frontmatter

`cacheTtl` is a value inside the `experimental` frontmatter field of a Claude Code subagent, and it sets the prompt cache time to live (TTL) for that subagent's requests. It accepts `5m` or `1h` and requires Claude Code v2.1.248 or later. While your Claude subscription is using usage credits, a `1h` value here is ignored. `FORCE_PROMPT_CACHING_5M=1`, `CLAUDE_CODE_SUBAGENT_PROMPT_CACHE_TTL`, and `subagentPromptCacheTtl` all take priority over it.